**Fewer guesses about payroll, deductions and vendors**

Real payroll data replaces estimated wage figures in a quarterly tax calculation and shows which 1099s have already gone out, so an already-issued form is flagged and not duplicated. Gusto supplies that data: wages, withholdings and contractor payments. For the deduction side, card spend and expense records come from Ramp and Expensify, whose vendor payments also help check the 1099 list for gaps. Expenses unlikely to survive substantiation, the flag an accountant most wants before filing, surface through Expensify's receipt filter. All three are additional sources for the `tax-season-organizer` skill in Anthropic's small-business plugin.